**What's a clean way to route Claude responses in Python without a pile of nested ifs?**

Use `match` on `stop_reason`, the Messages API field that says why Claude stopped generating:

```python
def handle_response(response):
    match response.stop_reason:
        case "tool_use":
            return handle_tool_use(response)
        case "max_tokens":
            return handle_truncation(response)
        case "model_context_window_exceeded":
            return handle_context_limit(response)
        case "pause_turn":
            return handle_pause(response)
        case "refusal":
            return handle_refusal(response)
        case _:
            return next(
                (block.text for block in response.content if block.type == "text"),
                "",
            )
```

The `handle_*` functions are yours to write. Watch the last branch: `case _:` takes `end_turn`, but it also accepts every unlisted value as a complete response. With structured outputs or strict tools, add a `schema_enforcement_failed` case, because a response with that value may not match your schema and must be discarded with its tool calls unrun.